**Code review: a warehouse assistant that discards Claude's reasoning**

This Python helper belongs to a small inventory agent on the Claude API. The agent has thinking turned on, which lets Claude reason before it answers. It runs a tool loop, a series of requests in which Claude calls tools and the application returns the results.

```python
def record_step(history, answer_text, usage):
    history.append(answer_text)
    thinking = usage["output_tokens_details"]["thinking_tokens"]
    return usage["output_tokens"] + thinking
```

**Comment 1: the history holds only text.** The pull request says that the agent should reason between tool calls and remember that reasoning on later turns. Thinking supports both goals, but the helper saves only the answer. When thinking runs inside a tool loop, the application has thinking blocks to return to the API, and this history has none to send.

**Comment 2: plan for two block kinds.** Reasoning can arrive as a thinking block or as a redacted thinking block. The storage code should account for both.

**Comment 3: a block is more than its readable text.** Thinking blocks come with summaries and signatures. Saving the summary string is different from saving the block, and the block is what an application can send back.

**Comment 4: the return value counts thinking twice.** `output_tokens` is the billed number for the response and already includes the full thinking. `thinking_tokens` is a portion of that total. With 505 output tokens and 163 thinking tokens, the helper returns 668, while 505 are billed as output.

**Comment 5: expect more input after the fix.** An earlier thinking block that remains in the context is billed as input at the length of the full thinking, not of its summary. A block that the API strips or drops has no charge.